A `raw_data` tab of roughly 29 columns, including Cost Basis columns, sitting beside `Summary` and `Inventory Reconciliation` marks a TRES Finance XLSX file as a Cost Basis Roll Forward report. A workbook with the tabs `Summary`, `Inventory Reconciliation`, `Running Token Reconciliation`, `Running Fiat Reconciliation`, `Historical Token Reconciliation`, `Historical Fiat Reconciliation` and `Roll Forward Reconciliation` is a Ledger Reconciliation report. These identifications are the ones given by tres-report-analyzer, a skill in the TRES Finance plugin for Claude Code.